A short drain loop for a self-hosted Claude Managed Agents environment can look as if it is missing code. It has no `if` statement testing `work.data.type`, and its Python poller is told `auto_stop=False`, so the poller posts no stop signal when the iterator exits. Neither is an oversight. The method that services each claimed item passes over non-session work on its own, and it force-stops the work item without relying on the poller. That method is `handle_item`.